A home-renovation planner caches a count of the notes that its agent holds for each project. The developer expects one removal message per note when a project is wiped, and plans to count down to zero.

No such messages exist in Claude Managed Agents webhooks (beta). Individual memories and memory versions emit no webhook events at all. Deleting a memory store cascades to its memories and their versions, and the single `memory_store.deleted` event is the only signal. It also fires when the deleted store was already archived. Nothing remains to fetch, so the event is final. In a Python Flask handler:

```python
if event.data.type == "memory_store.deleted":
    clear_project_cache(event.data.id)
return "", 204
```

`clear_project_cache` is the planner's own function, and it drops everything cached under that store's ID.